**Is it safe to assume `session.outcome_evaluation_ended` reaches me before `session.status_idled`, since the evaluation finishes first?**

It isn't. Claude Managed Agents webhooks (beta) come with no ordering guarantee, so the idle event may land first even when the outcome was produced earlier. Other resources behave the same way: a `.deleted` event can show up ahead of the `.archived` event for the same resource.

Read each webhook as a cue to go and look. Fetch the resource named in `data.id` and base your state on what the API returns, ignoring arrival sequence. For a session in the Python SDK:

```python
session = client.beta.sessions.retrieve(event.data.id)
```